# Forum thread: "Can I just paste the command that bootstrap printed?"

**oksana_r:** I ran `cma-server-admin bootstrap` against my self-hosted Claude Managed Agents server (quickstart stack, on my laptop). It printed three `export` lines and a command that starts a worker. Can I paste all of it into the same terminal for a quick experiment?

**lenz:** Open a new shell where `ANTHROPIC_API_KEY` isn't set, so the server API key stays out of the worker's variables. Run the exports for `ANTHROPIC_BASE_URL`, `ANTHROPIC_ENVIRONMENT_ID` and `ANTHROPIC_ENVIRONMENT_KEY` there. Skip the printed command and use these:

```bash
mkdir -p "$HOME/cma-workspace" "$HOME/.config/cma"
cat > "$HOME/.config/cma/worker.inputrc" <<'EOF'
$include /etc/inputrc
set disable-completion on
EOF
histchars= HISTFILE=/dev/null INPUTRC="$HOME/.config/cma/worker.inputrc" \
  ant beta:worker poll --workdir "$HOME/cma-workspace"
```

You need the `mkdir` because the worker won't create its working directory.

**oksana_r:** What are the three variables for?

**lenz:** They configure the shell behind the worker's `bash` tool. `histchars=` stops `!` from being read as a history reference. `HISTFILE=/dev/null` means no history file is read or written. The `INPUTRC` file turns off completion, which would otherwise consume every tab character in a command. It lives outside the working directory because the agent's file tools could rewrite it there.

**oksana_r:** So my keys are hidden from the agent now?

**lenz:** No. The agent's commands can read everything you can, and on the quickstart machine that includes the keys in `.env`. Prefer a disposable machine.

**amadou:** Two more limits. Use this worker for nothing else, since it holds the environment key and runs every session's tools in one process. It also doesn't clone a session's repositories. The session runs without them, and your client gets no error.